**We fixed the wrong domain on our Claude Enterprise MCP tunnel and calls work again. Is there anything left to clean up?**

Yes. Once the correct tunnel domain or ID is deployed, the last job is to revoke credentials that are no longer used. Work in this order:

1. Have an Owner revoke the setup tokens you got for the correct tunnel.
2. Compare certificate authority (CA) fingerprints between this install and the wrong tunnel's installs.
3. Have an Owner revoke credentials on the wrong tunnel.
4. On Helm, delete the old connect token Secret if you replaced it.
5. With Argo CD, restore `setup.skip` and automated sync.

The first step always applies. The second and third apply only when another tunnel was involved. Research preview tunnels in claude.ai need release 3.0.0 or later for this procedure.